The offline package for Claude Desktop on third-party (3P) on Linux changes what download failure messages can mean. On a Linux device with that package, messages about the VM workspace or the Claude CLI binary (the agent helper), such as **Couldn't download Claude's workspace** or **Couldn't download Claude Code**, can mean that a file in the package is damaged.